What does the server connect to? Who will use it? How large is its action surface? Does it need UI inside the chat? These four questions come ahead of any recommendation when a developer starts an MCP server with Anthropic's `mcp-server-dev` plugin. The skill that poses them, and picks a path from the replies, is `build-mcp-server`.